Can a Claude turn be paused and resumed with a token under ZDR? Yes: the Messages API beta that does this, Resumable Messages, is eligible for zero data retention. The feature's eligibility doesn't override whatever data retention requirements the chosen model has. It also doesn't carry over to Message Batches or message threads, neither of which qualifies for ZDR, with Resumable Messages or without them.